`autoSubmit` is a field in the `voice` settings object of Claude Code. Setting it to `true` makes hold-mode voice dictation send the prompt automatically when you release the key, as long as the transcript is at least three words long. By default, releasing the key only inserts the transcript, and Claude Code waits for `Enter`.

```json
{
  "voice": {
    "enabled": true,
    "autoSubmit": true
  }
}
```